The vidIQ connector, as described in its Claude marketplace listing, lets Claude carry out research on YouTube. The listing names eight things that Claude can research this way: keywords, trends, outlier videos, channels, competitors, transcripts, comments and performance data. This YouTube research is one part of the creator intelligence that vidIQ says it provides to Claude across YouTube, Instagram and TikTok.